Whether a person caused it decides if a plugin's settings event gets through in Claude Code when the sec-default mod is seated. That condition covers every settings event a plugin raises other than the read. For reading, a mod that the person installed has a call available to it, and that call is `$.settings.read`.